Both `COMPOSE_FILE` and `COMPOSE_PROJECT_NAME` describe a customized stack to Docker Compose while you upgrade self-hosted Claude Managed Agents. Export `COMPOSE_FILE` if the stack uses extra Compose files. The list must be complete, so it includes `docker-compose.yml` and any `docker-compose.override.yml` alongside the extras. For example:

```bash
export COMPOSE_FILE=docker-compose.yml:docker-compose.egress.yml
```

Export `COMPOSE_PROJECT_NAME` if the stack has a custom project name. Set both in the terminal where you run Compose commands.